`allowed_callers`, set to `["direct"]` on a web fetch tool definition, turns off dynamic filtering for `web_fetch_20260209` and later versions. Dynamic filtering is Claude's ability to write and run code that filters fetched content before it reaches the context window. It is also the reason that these versions are not eligible for Legacy ZDR or EFS ZDR (zero data retention) by default. The setting goes on the tool entry in a Messages API request:

```json
{
  "type": "web_fetch_20260209",
  "name": "web_fetch",
  "allowed_callers": ["direct"]
}
```